A user on a Free, Pro, Max, or Ultra plan who sends a shared Claude chat to just one friend hasn't restricted it to that friend. The private message alone won't put the chat into search results. The friend, however, is free to pass the address along or post it somewhere, and anyone who then has it can view the snapshot. Restricting viewers to chosen individuals isn't possible with a public link.